**Organization pin: a minimal Anthropic provider block**

The organization pin is the `organization_id` argument, which each Anthropic Terraform provider block on the Claude API must include. Cloud platforms use different arguments.

```hcl
provider "anthropic" {
  organization_id = "00000000-0000-0000-0000-000000000000"
}
```

Copy the value from the Organization settings page of the Claude Console or from `ant auth status` output. Ahead of any plan or apply, the provider verifies that its credentials belong to this organization. A mismatch halts the run with an error containing "refusing to plan or apply".